**Q: A colleague told me the Code w/ Claude 2026 talk on Managed Agents was purely a panel about where the industry is heading, with nothing on building. Is that right?**

That is only part of what it offered. The Code w/ Claude 2026 session titled "How to get to production faster with Claude Managed Agents" did feature industry leaders speaking on the future of agentic infrastructure. It also covered the fundamentals of building a production-grade agent and deploying it at scale. Its subject, Claude Managed Agents, is on the Claude Platform, and Anthropic describes it as handling secure infrastructure, state management, permissioning, and the reworking of agent loops that model upgrades used to require.